Priya, a backend developer at a logistics startup, had been copying files one by one into Claude to ask how her order-routing code worked. She wanted Claude to read the code straight from where it lives.

Claude's GitHub integration fits this job. It is available on every plan, including Free, and it retrieves three things from a repository: file names, file contents, and branch content. Questions such as "Where is the retry logic, and what happens when it gives up?" can be answered from that material.

To use it in a chat, Priya connects her GitHub account at https://claude.ai/customize/connectors/integration-github. She then selects **+** in the message box, chooses **Add from GitHub**, picks the repository, selects **Add repository**, and sends her question. Commit history, pull requests, issues, and repository metadata are not retrieved, so her questions should be about the code itself.